Recording, breakout and webinar are the three features named as places where a permission or role mismatch occurs in a Zoom Meeting SDK app on macOS. Custom UI mode is linked to a different kind of failure, namely issues with the ordering of delegates and controllers. Both associations appear among the failure domains in the macOS Lifecycle Workflow reference, which ships with the Zoom plugin for Claude in the `anthropics/knowledge-work-plugins` GitHub repository.